**Our pinned plugin's skills aren't usable. I set `served_version_id` to the current version again to nudge it, and nothing changed. Why?**

On a pinned plugin, setting the version that is already served registers nothing, and neither does an upload alone. Upload the files as a new version, then set `served_version_id` to that new version.

First rule out the version's content scan and the plugin's installation settings. No Plugins API field shows whether a stored upload completed its skill registration with claude.ai, and uploads that failed with errors other than `registration_pending` can also leave it incomplete.

An unpinned plugin follows the `registration_pending` recovery steps instead: upload the same files again, which reruns the registration and stores another identical version.